**Q: For consistency, our team lead wants every custom tool to return `status: "running"` first, even the currency lookup that answers in about a second. Any downside on the Claude Messages API?**

Yes, there is a cost. A `status: "running"` result makes the call async, meaning the real result is delivered later in a second `tool_result` block. That later delivery usually takes an additional request and an additional response. For a lookup that finishes in seconds, an ordinary result is simpler: run it, put the answer in one `tool_result`, and the call ends.

Async tools are intended for custom tools that take minutes, such as builds or test runs. Being async is decided by how you answer a call, not by the tool's definition, so fast and slow tools can sit together in the same `tools` array.